"Lay the groundwork" is the part of Claude Academy's AI Fluency for Scientists (beta) course that covers what to do before giving an AI your work. It advises developing a plan for how you will collaborate with the AI and deciding what data you feel comfortable sharing with it. Learners finish it with an understanding of different approaches to collaborating with AI and with rules for what they want to share.